**An untouched deployment is refused**

When `ant apply` declines to sync a Managed Agents deployment and no one has edited it, look first at the version of the Anthropic CLI. Anything below 2.18.0 should be upgraded to that release or a newer one. Certain earlier releases misinterpret part of the deployment's response and conclude that a change was made. The field that triggers this false edit is `async_tools`.